Someone who wants real-time access to Intercom customer support data from the terminal can get it by connecting their Intercom workspace to Claude Code. The tasks covered are searching conversations, analyzing support patterns, looking up contacts and companies, generating customer profiles and installing the Intercom Messenger chat widget. The integration that makes this connection is the Intercom plugin, which appears among the plugins in the Claude marketplace.